# Worked example: from an ad to an appointment to a campaign analysis

Suppose that a bicycle repair shop wants to advertise tune-ups, take appointments over WhatsApp, and later see how its messaging campaign performed. The shop is hypothetical. The three skills matched to its tasks come from WhatsApp Business Skills, a plugin by Automations.app in the Claude marketplace, and their abilities are given as the plugin's listing describes them.

**Step 1: the ad.** The shop needs ad copy and conversation starters. That work falls to `whatsapp-click-to-whatsapp-ads`, which plans Click-to-WhatsApp ads together with their copy and conversation starters. Because the same skill also audits such ads and covers attribution from spend to qualified chats, the shop could return to it once the ads exist.

**Step 2: the booking.** Next the shop wants customers to arrange a tune-up. The skill `whatsapp-flows-design` designs WhatsApp Flows, and appointments are one of its three named uses. The remaining two are lead qualification and structured customer intake, so a Flow for taking in customer details would be requested from this skill as well.

**Step 3: the analysis.** After its messaging campaign has run, the shop turns to `whatsapp-campaign-reporting`. This skill analyzes WhatsApp Business messaging campaigns from four kinds of material:

- exports
- dashboard metrics
- conversions
- cost data

Money appears in both the first and third steps, under different words and for different subjects. The ads skill works with spend and ties it to qualified chats for Click-to-WhatsApp ads. The reporting skill uses cost data as one input among four when it analyzes messaging campaigns.